No error email has arrived, so the operations lead for a ferry-timetable chatbot assumes that the findings the team uploaded on Tuesday were accepted. It is now Thursday, and Anthropic's request to look into those messages is still marked unresolved.

Silence isn't acceptance here. With Enterprise Frontier Safeguards (beta) on Claude Platform, that request is a Safety Case and the findings are a response file in `review-responses/`. Anthropic never notifies a team that a response file is invalid. The signal is the Safety Case file itself: `status.type` still reading `open` a full day after the write means the file needs a check and a replacement. The lead should confirm, among other rules, the required fields (`schema_version`, `case_id`, `submitted_at`, `determination`), the absence of extra fields, and the bucket's default encryption. Replacing is allowed until Anthropic reads a valid response; that first valid one counts and can't be changed.